A full-price charge at upgrade, followed by a renewal date slightly more than a month away, is expected for Claude subscriptions purchased through Google Play. Whatever value remained on the old plan is not lost: it turns into additional days on the new one, which is why the next renewal moves back by a few days. This applies when upgrading to a plan such as Claude Max from a Google Play subscription.